Two courts in the same state can differ materially in caption format, service requirements, page limits, filing windows and substantive rules, and the same holds across jurisdictions. For that reason, a clinic student whose matter sits in another court or state than the one configured in the clinic's CLAUDE.md is told to check with the supervisor before trusting a draft's format, deadlines or arguments. The warning comes from the draft skill of the legal-clinic plugin in Anthropic's claude-for-legal repository, whose drafts assume the configured state, court and local rules.